**Our clinic is pretty informal, and nobody keeps a master list of open cases. What happens if we try the semester handoff in Anthropic's legal-clinic plugin anyway?**

You will be asked for the list. The `/semester-handoff` skill in the claude-for-legal repository needs the clinic's active case list as input, and it does not generate handoffs from scratch without clinic data. Where no central list exists, its instructions to Claude are brief: "Ask for it. Don't guess."

If the clinic doesn't maintain such a list, the skill tells Claude to surface the gap as a blocker instead of inventing cases.